**Giving an unattended agent its logins**

Hiro handles sales operations for a furniture importer. His agent runs overnight and needs credentials for the company's CRM and shipping tools. Nobody is awake to hand them over when a run starts.

A Managed Agents deployment binds an agent to its credentials along with its environment, initial events and optional schedule. Credentials are stored in vaults, and the optional `vault_ids` array of the Claude API's beta `POST /v1/deployments` request lists the vaults by ID. The agent can use those stored credentials during sessions created from the deployment. The array accepts a maximum of 50 vault IDs.

```json
"vault_ids": ["CRM_VAULT_ID", "SHIPPING_VAULT_ID"]
```

The vaults need to stay in place. A deployment's `paused_reason` can report `vault_not_found_error` when a referenced vault no longer exists, or `vault_archived_error` when one is archived.